Search ads, social ads, display, sponsored content, and events count as paid channels. PR, influencer partnerships, guest posts, and community engagement count as earned. A blog, email, a website, and social media profiles are owned. This three-way grouping, in which social media profiles are owned while social ads are paid, is the list that Claude draws on for the Channel Strategy part of a brief under the campaign-plan skill in Anthropic's Marketing plugin.